Code that treats an explicit `null` differently from a left-out property needs the raw JSON text in the Anthropic Go SDK. The validity check on a response's `respjson.Field` metadata gives false for both cases, and also for a value that failed to unmarshal. The raw text differs: `"null"` for an explicit null and `""` for an omitted property. Those two strings have names, `respjson.Null` and `respjson.Omitted`, and the text comes from `.Raw()`.

```go
// res is a sample response struct with a Name property
if raw := res.JSON.Name.Raw(); raw == respjson.Null {
	println("name was null")
} else if raw == respjson.Omitted {
	println("name was omitted")
}
```